**I assumed I could send `page=2` to get the second batch of telemetry destinations. Isn't it a page number?**

No, `page` is an opaque cursor rather than a counter. On the Claude API's beta `GET /v1/organizations/telemetry_destinations` endpoint, you leave `page` out entirely for the first request. The response includes a `next_page` string, and you send that exact value as `page` to fetch the next set. Repeat until `next_page` comes back null, which marks the last page.

Here `$NEXT_PAGE` holds the `next_page` value from the previous response:

```bash
curl -G https://api.anthropic.com/v1/organizations/telemetry_destinations \
    --data-urlencode "page=$NEXT_PAGE" \
    -H 'anthropic-version: 2026-10-21' \
    -H "Authorization: Bearer $ANTHROPIC_API_KEY"
```